**Q: Our MCP server's maintainers ship new tools weekly. Could that break chats already in progress on Claude Fable 5.2?**

It can. With the MCP connector (the beta feature that lets Claude call a remote MCP server's tools from the Messages API), Claude Fable 5.2 counts a change to a server's tools as an edit to the conversation history. The next request in that conversation can then return a 400. Claude Opus 5.6, Claude Sonnet 5.6 and Claude Mythos 5.2 behave the same way.

On the Claude API and Claude Models on Google Cloud (Anthropic managed), pin the tool list: send beta `mcp-client-2026-09-15` on every request and pass assistant messages back unchanged, including their `mcp_tool_listing` blocks. On other platforms, set `thinking.block_binding.prefix_mismatch_behavior` to `"drop_block"` under beta `thinking-binding-controls-2026-08-01`, where offered.